At a civil engineering company, Cowork activity from office desktops appears on the usage dashboard, while surveyors working from site trailers leave no trace. The server that receives the data sits on the office network, which the trailers' connections can't reach.

The cause is how Cowork monitoring delivers events. By default, Cowork runs the OpenTelemetry (OTel) exporter on the user's device and sends events over that device's network connection. The collector, the server named in the **OTLP endpoint** field in **Organization settings > Data and privacy**, must therefore be reachable from users' devices. The network administrator's fix is to make the collector reachable from the connections the surveyors use. Monitoring is available for Team and Enterprise plans, and sessions that run on a user's computer need Claude desktop app version 1.1.4173 or later.